SEP-2149, the Model Context Protocol (MCP) proposal on group governance created on 2025-01-15 and now Final, listed several decision-related problems among its motivations. Unclear authority meant it was not always evident which decisions a working group could make autonomously and which needed Core Maintainer approval, and this caused hesitation and bottlenecks. Inconsistent decision-making meant a decision from one meeting could be contradicted in another with no clear resolution process. Missing escalation paths left stuck groups in prolonged disagreements or led to abandoned initiatives. Core Maintainer is a role on the MCP Contributor Ladder.